While building an internal admin panel, Mei adds a "retire this job" button for her team's agent automations. She has to decide what the panel should treat as success, and whether the reply will contain anything worth displaying or just an empty acknowledgment.

The button maps to Archive Deployment in the Claude API's Managed Agents beta, called as `POST /v1/deployments/{deployment_id}/archive`. A deployment here is a configured instance of an agent, bound to its environment, credentials, initial events and optional schedule. When the request succeeds, the API answers with HTTP status 200, and the body is a `BetaManagedAgentsDeployment` object describing the deployment.

Mei's panel can therefore check for a 200 and parse the JSON body as a deployment. The example response includes fields such as `id`, `name`, `status` and `archived_at`, which gives her values she can show on the confirmation screen.